**Q: I'm new to the Zoom Apps SDK. I assumed I could call `getMeetingContext()` as my very first line and handle setup later. Is that okay?**

No. In the Zoom Apps SDK (`@zoom/appssdk`), `zoomSdk.config(options)` must be called first, as the API reference in the Zoom plugin for Claude states in bold. That call initializes the SDK and declares your app's capabilities, given as an array of API names.

```javascript
const configResponse = await zoomSdk.config({
  capabilities: ['getMeetingContext', 'shareApp', ...],
  version: '0.16'
});
// Returns: { runningContext, clientVersion, unsupportedApis }
```

The `...` stands in for further capability names. The example passes version `'0.16'`, and the response carries three fields: `runningContext`, `clientVersion` and `unsupportedApis`. Make the `getMeetingContext()` call after this one.